**Would splitting a simulation across eight worker processes speed it up inside Claude's code execution tool?**

Don't plan on it, because the container has 1 CPU. The code execution tool on the Claude API runs Claude's code in an isolated container, and its resources are these:

- 1 CPU
- 5 GiB of RAM
- 5 GiB of disk
- Python 3.11

Size the simulation and its output files against those memory and disk figures, and write it for Python 3.11. The container is also fully sandboxed with no internet access, so the workers can't hand jobs to a remote cluster or call an outside service for inputs.